Amara leads a payments team whose service is one folder inside her bank's much larger shared repository. She wants to modernize only that folder and wonders whether treating it as a self-contained system is safe.

The code-modernization plugin's modernize-preflight command tests exactly this in Check 6, Scope boundary. Every later command assumes that `legacy/$system`, the folder holding or linking to the code, is the whole system. When it is really a monorepo module, one solution folder, or a subsystem sharing includes with siblings, the command calls that assumption the most dangerous in the run, because nothing else checks it.

Check 6 first resolves any symlink. It then looks for a repository, solution or reactor root above the directory, and for manifests or includes inside it that reach outside. If either turns up, as it would for Amara, it reports dependencies in both directions. For a standalone repository, one line saying so is the whole check.